Rerunning key creation and public key publication on a working self-hosted Claude Managed Agents deployment is risky: the existing key can be overwritten and a different one published, which leads receivers (the MCP servers or gateways that check agent tokens) to reject what your servers send. Those two actions are the second and third of six. Choosing the issuer URL precedes them; handing the key to the server, editing the settings file, and restarting follow. Together they make up issuer setup for agent identity.